**Why a fresh workspace is the better target for your key**

Attach your own encryption key to a Claude Platform workspace that has been in use for a while, and its earlier data remains encrypted under Anthropic's key. A newly created workspace has no such earlier data, which makes it the recommended choice. New or old, the workspace must retain data to qualify. Settle these points before the attach step of customer-managed encryption key (CMEK) setup in the Admin API, a step that is irreversible.